**If someone gets hold of an agent identity token from my self-hosted Claude Managed Agents server, what can they do with it?**

They can act as that agent at the token's audience, the receiver it was issued for, until the token expires. An agent identity token is a short-lived JWT that your server signs to name an agent on its MCP calls, and possession is enough to use it. For that reason, send tokens only to MCP servers run by an operator you trust.

You restrict the destinations in the settings file. Each audience under `agent_identity` lists `urls`, the URL prefixes of MCP servers allowed to receive a token for it:

```yaml
agent_identity:
  issuer: https://agents.example.com
  key_file: /run/cma-server/agent-identity/signing-key.pem
  direct:
    audiences:
      - audience: https://mcp-gateway.example.com
        urls:
          - https://mcp-gateway.example.com
```